Resumable Messages, the Claude API beta feature enabled with the header `resumption-2026-10-08`, supports fourteen models:

- Fable: `claude-fable-5-2`, `claude-fable-5-1`, `claude-fable-5`
- Mythos: `claude-mythos-5-2`, `claude-mythos-5-1`, `claude-mythos-5`
- Opus: `claude-opus-5-6`, `claude-opus-5-5`, `claude-opus-5`, `claude-opus-4-8`
- Sonnet: `claude-sonnet-5-6`, `claude-sonnet-5-5`, `claude-sonnet-5`
- Haiku: `claude-haiku-5-5`

The list holds three models each from the Fable, Mythos and Sonnet families, four Opus models and one Haiku model.